**Refused region, project number, or bucket name**

Anthropic can refuse three values of a Google Cloud Storage bucket when you activate it for customer-owned storage under Enterprise Frontier Safeguards (beta): the region, the project number, and the bucket name. A script that handles this refusal can't match on an error code, because none is sent. The instructions arrive in the error's `message` instead. From the Claude Admin API, the refusal shows up as a 400 response to the External Storage activate request (External Storage being Anthropic's record of the bucket) with `error.details.error_code` absent.